A founder of a small software company is six weeks from releasing a new product. She has a goal in her head and some scattered notes, but nothing a team could execute. The campaign-plan skill in the Marketing plugin, part of Anthropic's knowledge-work-plugins repository on GitHub, addresses this gap. It generates a full marketing campaign brief with objectives, audience, messaging, channel strategy, a content calendar, and success metrics.

The skill is meant for planning a product launch, a lead-gen push, or an awareness campaign. It also applies when someone needs a week-by-week content calendar with dependencies, or wants to translate a marketing goal into a structured, executable plan. The plugin is primarily designed for Cowork, Anthropic's agentic desktop application, and also works in Claude Code. She can install it with:

```bash
claude plugin marketplace add anthropics/knowledge-work-plugins
claude plugin install marketing@knowledge-work-plugins
```